**Sanity check: my Claude sign-in token request sends `code`, `client_id` and `redirect_uri`. What am I leaving out? We use a client assertion.**

Four fields: `grant_type`, `code_verifier`, `client_assertion_type` and `client_assertion`. An app that authenticates with a client assertion (a short-lived JWT from its identity provider) posts seven JSON fields to `https://auth.claude.com/v1/oauth/token`:

```json
{
  "grant_type": "authorization_code",
  "code": "AUTH_CODE",
  "code_verifier": "STORED_CODE_VERIFIER",
  "redirect_uri": "https://app.example.com/claude/callback",
  "client_id": "clid_01ABcDeFgHiJkLmNoPqRsTuV",
  "client_assertion_type": "urn:ietf:params:oauth:client-assertion-type:jwt-bearer",
  "client_assertion": "JWT_FROM_YOUR_IDENTITY_PROVIDER"
}
```

The uppercase values are placeholders, and the verifier is the PKCE value saved when the sign-in began. If an authentication library runs your flow, replacing its token request with this one might make it skip security checks. Sign in with Claude is in beta, so parameters can change.